**Before we sign with a cloud vendor, which offerings come up short on preserved thinking models, and by how much?**

Preserved thinking, which determines the thinking blocks from earlier turns that Claude can use, exists on nine models in total. Three offerings list fewer than that:

| Offering | Models listed |
| --- | --- |
| Claude Platform on AWS | 7 |
| Amazon Bedrock (not bedrock-runtime) | 4 |
| Microsoft Foundry (hosted on Azure) | 4 |

Claude Platform on AWS lacks only Claude Mythos 5.2 and Claude Mythos 5.1. The two four-model offerings each have a sibling that lists all nine in the Messages API: Amazon Bedrock (bedrock-runtime) and Microsoft Foundry (hosted on Anthropic).